**Why is `to_agent_name` missing from half of my cross-thread message events?** *My logger prints it for some and finds nothing for the rest.*

Two different events are involved, and each names only the other party. Claude Managed Agents (beta) multiagent sessions use this pair for messages between threads, where a thread is one agent's isolated event stream:

- `agent.thread_message_sent` says this thread sent a message to another thread. It carries `to_session_thread_id`, `to_agent_name` and `content`.
- `agent.thread_message_received` says a message reached this thread from another. It carries `from_session_thread_id`, `from_agent_name` and `content`.

The events without `to_agent_name` are most likely the received ones, so read `from_agent_name` on those. In both cases "this thread" is the thread whose stream delivered the event, which is not always the coordinator's.